**Code review: a wrapper that shrinks the eval when money runs low**

This Python helper was proposed for a hill-climb loop, which reruns an eval of a Claude app after each change to see whether the change helped.

```python
import random

def cases_for_round(cases, spent, ceiling):
    if spent > 0.5 * ceiling:
        return random.sample(cases, len(cases) // 2)
    return cases
```

**Blocking: the case set changes without anyone being told.** By default every round runs the same cases, no matter which savings were agreed. Quietly dropping cases to fit a limit is never acceptable. Please remove the branch.

**Blocking: it breaks the approved plan.** The ceiling came from `(N + 1) × R × $X`: a baseline plus N rounds, times R reps (repetitions of the set), times the cost $X of one pass at one rep. The rounds, reps and case count behind that number have to match what runs. When added reps or the data split threaten to exceed the ceiling, stop and flag it first.

**Suggested route.** Take the overrun to whoever owns the budget, with four options: plan fewer rounds, use fewer reps, grade with a cheaper judge model, or trim to the discriminating cases.

If they pick trimming, a random draw is the wrong selector. Discriminating cases are chosen from baseline data: compute each case's variance across the baseline reps, sort by it, and keep the top K. Fix that list once and reuse it each round. The trimmed loop also owes a closing check, in which the full set runs against both the baseline and the winning configuration to confirm the result.